**My onboarding script for Bedrock creates a user profile, a project and storage for everyone. Which parts can it skip when a customer won't be using EFS?**

For an end customer without Enterprise Frontier Safeguards (EFS) on Amazon Bedrock, skip the project. Keep the user profile, which identifies the customer to Anthropic, but create it without the attestation. Requests for that customer then send only the user profile ID.

The bucket and key are saved on an EFS customer's project, so that step drops out as well. If a non-EFS customer's requests are retained, Amazon stores and reviews them.

One account-level step may apply: serving Claude Fable models or Claude Opus 5.6 to these customers requires the `aws_review` retention mode in each Region you use.